**How DXC's Workers' Compensation Smart App Took Shape, Stage by Stage**

DXC Technology builds Smart Apps, which are purpose-built agents for single insurance jobs. First notice of loss, the step when an accident is reported, is one such job. The sequence below follows a Smart App that calculates pre-injury average weekly earnings, the figure that sets what an injured worker receives while recovering. It draws on Anthropic's DXC customer story, which quotes DXC executive Bill Pieroni and does not specify a Claude model version.

1. **Inputs.** DXC gave Claude the regulations, the legislation and documented rules, along with DXC's system algorithms and DXC's own calculators.
2. **A working build.** By Pieroni's account, a working Smart App was standing in eight hours.
3. **First pass.** Running on Claude, the app was 80% right on its first pass.
4. **Expert review.** Claims experts took the remaining 20% of decision-making, and their review further trained the model.
5. **Result so far.** The share of the calculation that requires human judgment has already fallen from 70% to 20%.
6. **Expected direction.** Pieroni expects that the human share eventually "gets whittled to nothing." This last stage is his expectation and has not been reported as a result.

Stages four and five form a feedback loop, in which expert review of the app's work trains the model further. Pieroni regards that loop as the point of the exercise: "Every decision and outcome becomes the signal for the next one."